Before committing to anything, Dmitri, who sells handmade furniture online, wants to know what events can set off an automatic task. His orders come through a store, his payments through a processor, and his consultations through a booking page.

In the Zapier connector for Claude, the event that starts an automation is called a trigger. The listing names these triggers among those available: Facebook Lead Ads, Typeform, Jotform, Google Forms, Shopify orders, Stripe payments, Calendly bookings, new Google Sheets rows, Gmail or Outlook email, and webhooks. If Dmitri's store is Shopify, his payments run through Stripe and his bookings come from Calendly, each of those events appears in the list, so each can start an automation that he describes to Claude in plain words.